**CodeRabbit and Claude: Questions and Answers**

*What does Claude do in CodeRabbit?*
CodeRabbit is a code review platform, and Claude powers its context engine and its review harness. Claude's work there is grounded in each team's own codebase and team conventions.

*In which tools does it work?*
Four places are named in CodeRabbit's Claude Marketplace listing: the team's Git environment, its IDE (integrated development environment), Slack and its ticketing tools. Claude works directly inside them.

*What can a team do with CodeRabbit in Slack?*
CodeRabbit brings an understanding of the codebase into Slack. Engineers can draw on it for planning, for review, for triaging tickets and for incident response, all without moving to a different tool.

*How does CodeRabbit build context that a whole team shares?*
It maintains persistent records of three things: the decisions a team has made, the conventions it follows, and the intent of past pull requests (PRs), the proposed code changes that went through review. The listing states that these records keep every engineer and every agent aligned from one session to the next and across codebases.

*How is CodeRabbit purchased?*
It is available through the Claude Marketplace. An organization that already holds an Anthropic commitment can apply that commitment toward CodeRabbit.